A request that enables a federation rule for a workspace in the Claude API can carry a version string and a list of beta values, and neither one is mandatory. The version travels in `anthropic-version` (a string) and the beta list in `anthropic-beta` (an array of AnthropicBeta values). Both are optional headers of Add Federation Rule Workspace, the beta endpoint `POST /v1/organizations/federation_rules/{federation_rule_id}/workspaces`. In curl, the version header looks like `-H 'anthropic-version: 2026-10-21'`.